The document skill is one of four skills in the CoSens plugin for Claude. It tells Claude to upload long files and documents to cosens using the `document_upload` tool so that they become searchable memory. The skill's description in the marketplace listing carries a condition: the files and documents uploaded are authorized ones.